**Q: What does DoorDash's CTO credit for getting Claude Code rolled out, and did security take a back seat?**

Andy Fang, DoorDash's co-founder and CTO, traced the rollout of the coding agent Claude Code to executive leadership support and to a partnership with IT, security and engineering. That partnership aimed to give people the available tools as quickly as possible, to avoid being stringent on budgets at the start, and to optimize for letting people explore.

Security stayed involved. In their Office Hours conversation, Claude Code creator Boris Cherny of Anthropic said "security is not negotiable," and Fang agreed, adding that security was "very much in the loop." He said the security team moved quickly with the industry while keeping its eyes on the types of tools people were getting access to.